**I'm fairly new to device management, so forgive me if this is obvious. We already use Microsoft Intune, and I assumed Tanium Cloud can't work alongside it. Is that so?**

No, the two can be used together. Tanium Cloud, an endpoint security and management product available through the Claude Marketplace, supports Microsoft Intune co-management, according to its listing there. Co-management means that Tanium Cloud and Intune share in managing the devices. The listing gives the purpose as "unified, real-time device management across your estate", where the estate is the full set of devices that an organization runs. Intune support is listed separately from Tanium Cloud's integrations with Microsoft security products such as Microsoft Sentinel and Microsoft Defender XDR.